**Finishing directory sync on the identity provider side**

*Q: Okay, I generated the token in the Claude for Government portal and copied the SCIM base URL, and nothing has shown up. What's left for me to do, and how will I know it worked?*

The rest happens in your identity provider. Open its provisioning settings, paste in both the SCIM base URL and the token, choose which users and groups to sync, and turn provisioning on.

After the first sync, return to the page in the tenant view of the Claude for Government web portal where you set up SCIM provisioning, under Identity and access. Your groups appear there under Directory groups. Synced people who aren't yet linked to an account wait in a list on the same page.